FlitIQ's MCP plugin for Claude, listed as FlitIQ — FMCSA Carrier Intelligence, supplies several kinds of motor carrier data. According to its listing, these are carrier identity, CSA BASIC scores, real insurance carrier names and policy detail, recent inspections, recent crashes, and per-docket operating authority. The insurance policy detail covers BIPD primary/excess, cargo, and trust.